Parts suppliers text an auto repair shop, and the shop assistant's code forwards every text to Claude unlabeled, as a message of its own. "In stock, order confirmed" arrives this way while a slow inventory lookup is still open.

The lookup uses async tools on the Claude Messages API, with a `tool_result` marked `status: "running"` until the real answer is sent. During that time, Claude sometimes takes outside text in a `user` message for the running call's result. When an application relays such text, two rules apply: its code says where the text came from, and the text isn't sent as a `user` message on its own. The shop's code can add the label in Python:

```python
relayed = f"Text message from parts supplier {supplier_name}:\n{sms_body}"
```

Charging a customer for the part should still depend on a check in the shop's code.